**Decision guide: which delegation pattern fits the task in Claude Managed Agents?**

Multiagent coordination in Claude Managed Agents (beta) suits complex tasks of two shapes: work that reaches across a variety of surfaces, and work made of several well-scoped tasks that serve one goal. Once a task qualifies, three patterns work well. The settings below belong to the `multiagent_20261001` type. Amazon Bedrock offers neither that type nor advisor models.

**Are the subtasks independent?** Choose parallelization. The agent fans out the pieces at the same time, such as searching several sources or analyzing separate files, and then synthesizes the results. Inline agents can do this work without preparation. An inline agent is an unsaved agent that the session's agent or a workflow (a background program that runs many agents) defines while handing out work. It uses the session agent's model, tools, MCP servers, and skills.

**Do the subtasks call for different expertise?** Choose specialization. A security agent and a documentation agent, each with a domain-focused system prompt and tools, replace one agent loaded with every capability. Predefined agents fit this pattern. You create them ahead of time and list them in the `multiagent` block, and each keeps its own model, system prompt, tools, MCP servers, and skills.

**Are only a few subtasks hard?** Choose escalation, in which a more capable agent or model handles that subset. To consult a model, give the session an advisor:

```json
{
  "multiagent": {
    "type": "multiagent_20261001",
    "advisor": {"type": "enabled", "model": "<model id>"}
  }
}
```

The session's primary thread, where the session's own agent reports activity, can then ask that model for guidance mid-turn. The advisor is its own setting and is never written as a `predefined_agents` entry.